An app that has to work with Zoom Meetings, Webinars, Rooms or Phone can be built as a General App on Zoom Marketplace. So can one that interacts with Team Chat, Contact Center, Whiteboard, Virtual Agent, Events, Mail or Workflows. Each of these Zoom products is a product context for the app, and the App Types reference of the Zoom plugin for Claude calls such contexts surfaces.